**Q: I want to stop paying for my Claude subscription. Am I locked in, and where do I actually do it?**

You are not locked in. A Claude Pro, Max, or Ultra subscription can be cancelled at any time. The steps depend on where you originally signed up, so use that platform's cancellation path. If you subscribed on the web version of Claude (claude.ai) or in Claude Desktop, you cancel from Settings > Billing there. If you subscribed through Claude for iOS, you cancel through the iOS route, and if you subscribed through Claude for Android, you cancel through the Android route with Google Play. Cancel at least 24 hours before your next billing date to avoid another charge.